**Q: If I add a `search_result` block with a URL in `Source`, Claude goes and searches or fetches that page for me, right?**

That's not how the block works. With `search_result` blocks in the Claude API, your application does the retrieval and supplies the text. You run the lookup against whatever store you have, put the passage in the block's content, and send it. Claude then answers, and the text it cites comes back on the response's text blocks.

In the Anthropic Go SDK, the passage goes in the `Content` field of `anthropic.SearchResultBlockParam`, next to `Source` and `Title`. Set `Citations` to `anthropic.CitationsConfigParam{Enabled: anthropic.Bool(true)}` on the block, then read the `Citations` field of each `TextBlock` in the response to see which of your text Claude cited.